**Getting Salesforce child records alongside their parent**

Five levels of nesting are available when a SOQL query fetches child records together with a parent, up from 1 on older Salesforce API versions. Writing such a query starts with a describe call on the parent object, whose `childRelationships[].relationshipName` values supply what goes after the inner `FROM`. The object's own name does not belong there. The correct value is usually a plural like `Contacts`, or `ChildObjects__r` in the custom case. Anthropic's claude-tag-plugins salesforce plugin documents this construct as the child relationship subquery.

```
SELECT Id, (SELECT Id, Email FROM Contacts) FROM Account
```